A developer building a greeting-card shop wants three candidate verses per order so the customer can pick one. The code already uses the OpenAI Python SDK, now pointed at the Claude API, and it loops over `response.choices` expecting several entries.

The Claude API's OpenAI SDK compatibility layer, which lets an official OpenAI SDK call Claude models for testing and comparison, returns a `choices[]` array whose length is always 1. The request side matches: `n` must be exactly 1, and any other value returns a 400 error. Three verses therefore take three requests, each read at index 0.

```python
import os
from openai import OpenAI

client = OpenAI(
    api_key=os.environ.get("ANTHROPIC_API_KEY"),
    base_url="https://api.anthropic.com/v1/",
)

for _ in range(3):
    response = client.chat.completions.create(
        model="claude-opus-5-6",
        messages=[{"role": "user", "content": "Write a birthday verse."}],
    )
    print(response.choices[0].message.content)
```